A career changer in his first week as a project coordinator keeps hearing that the team's old way of shipping software was slow, and he wants to know which steps ate the time. Anthropic's 2026 Agentic Coding Trends Report lists the eight stages of the traditional software development lifecycle (SDLC), the process used before agentic coding tools, with a duration for each:

1. Requirements and planning (days to weeks)
2. System design (weeks)
3. Implementation and coding (weeks to months)
4. Testing and QA (days to weeks)
5. Code review (days)
6. Deploy and release (days)
7. Monitoring and observability (ongoing)
8. Feedback and iteration (continuous)

Implementation and coding is the only stage the report measures in months. A full traditional cycle runs weeks to months in the report's comparison, with work moving through sequential handoffs and humans coding everything.